# Worked example: a brainstorm that becomes a recommendation

This hypothetical exchange applies Anthropic's `discernment-nudge` skill from the anthropics/skills GitHub repository. The skill tells Claude when to add a nudge, meaning a few follow-up questions that help the user examine an answer before acting on it. Assume that no nudge has yet appeared in the conversation, since the skill permits only one.

**First request.** A user asks Claude to brainstorm ways to market a product, and Claude lists ideas. The skill treats pure brainstorming as usually needing no nudge, because the user judges the ideas, so the reply ends with the list.

**Second request.** The user asks which idea to pursue, and Claude's reply takes the form "go with option B because…". This is now a concrete recommendation, and the skill says that such a part can merit a nudge even though the brainstorm didn't.

**Order of the reply.** Claude gives the whole recommendation before anything else. The nudge is then appended as plain text after a blank line, where the user can skip it easily.

**Choosing the questions.** Each prompt must serve one of three purposes, so Claude looks through its recommendation for matching material:

- If the answer quoted a fact or figure, a prompt can ask how to check it or how it compares with the user's own data.
- If the case for option B took a reasoning step or rested on an assumption, a prompt can invite the user to probe it.
- If Claude had to guess at something the user never mentioned, a prompt can raise that missing context.